`enabledPlugins` is a Claude Code project setting that turns a plugin on for everyone working in a repository. A code intelligence plugin, which connects Claude to a language server for definitions, references, and type errors, is one example of a plugin you can add there. The setting does not remove the installation step: every person on the team still installs the plugin themselves.